A bike-share operator's agent triages station maintenance reports, using an MCP server for fleet data and a tool with a restrictive permission policy. For big backlogs the agent invents helpers on the fly, and the operations engineer wants to know what those helpers can reach.

This is how dynamic workflows behave in Claude Managed Agents (beta): the session's agent writes a workflow, and the workflow can define its own agents. A workflow-defined agent inherits as follows:

- Its system prompt comes from the workflow.
- Its model is the session agent's model.
- It gets the session agent's `tools`, `mcp_servers` and skills. Today that means all of them, but the API doesn't promise this.
- Its tools keep their permission policies.

The restrictive policy therefore still applies inside the run. If a helper needs a different model or tool set, the engineer lists a separately configured agent in `workflows.predefined_agents`.